**A script ends because the thread's scripts hold too much memory**

A script can be ended by the server even when a different script pushed usage too high. Its open calls are closed, more than one script may go, and the agent receives an error. The cause is the shared memory limit that Claude Managed Agents applies with async tools (beta). It sums a thread's open scripts along with their data and open calls, and the threshold can drop when memory use is heavy in other threads or sessions.